Moving a router-and-subagents system toward one agent loop takes six numbered steps in Anthropic's single-agent-loop skill (anthropics/single-agent-loop-kit). The work opens with the audit (step 0, `steps/00-audit.md`) and the baseline (step 1, `steps/01-baseline.md`). The middle three, merge (`steps/02-merge.md`), fold (`steps/03-fold.md`) and keep as a tool (`steps/04-as-tool.md`), are steps 2, 3 and 4, and they recur for each row of the plan. Upkeep (step 5, `steps/05-upkeep.md`) comes last. The skill's instruction to Claude about these files is "Read only the file for the step you are on."